A developer of a grant-proposal editor must decide what to tell a customer whose non-streamed request returned `402 linked_organization_billing_unavailable`. The editor uses linked billing, a Claude Platform OAuth beta feature that charges Claude API usage to the customer's Claude organization.

The meaning depends on timing. Before a reply starts, Anthropic can't bill the organization, for example because it's suspended, and the response gives no reason. After Claude has started a reply, the credit usually ran out, though a suspension can also cut a reply.

A request that isn't streamed gets HTTP `402` either way, so the developer covers both: she asks the customer to check their Claude account and billing status with Anthropic, and to buy credits on their Billing page. A customer who had no credit when the request arrived would have received `linked_organization_spend_limit_reached` instead.